A maintainer of a plugin in an official Claude Code marketplace wants to record that an export feature went poorly for a user. His call rejects instead of resolving:

```js
$.telemetry.mark({ feature: "export", kind: "sad" })
```

The rejection comes from Claude Code's `telemetry` mod. Its gate let the official plugin through, but beneath that gate the mod's hooks on `telemetry.log` and `telemetry.mark` check each entry before queuing it as an analytics row. A valid entry is queued and the hook answers `{ value }`. An entry that breaks a rule gets `{ deny }` with the reason, so the caller's promise rejects naming that reason.

Here the broken rule is that a `sad` or `bad` mark requires a `reason`, a snake_case token. He can read the cause in the rejected promise, add the `reason`, and the call resolves once the row is queued.